**Q: Something puzzles me about the commerce-agents merchant agent. Staging a change normally shows a preview card by itself, but the hosted version makes a separate tool call to show it. Why the difference?**

The setting behind this is `stage_shows_preview` in `merchant_agent/config.py` of anthropics/commerce-agents. It is on by default, and while it is on, the `stage_*` tools emit the `change_preview` card through the same runner that `present_change_preview` uses. The MCP server turns the setting off because its executor events do not reach the operator. The hosted agent therefore calls `present_change_preview` itself, and that tool can also show an earlier change again. However the card reaches the operator, showing it marks nothing as approved.